`retrieveMetadata` and `download` are two methods under `client.beta.files` in the TypeScript SDK, and each takes the ID of a file in the Claude Platform Files API. The first calls `GET /v1/files/{id}` and returns metadata, meaning information about the file. The second calls `GET /v1/files/{id}/content` and downloads the file itself as a `Response`. For an output from a Claude Managed Agents session, the two calls look like this:

```ts
const metadata = await client.beta.files.retrieveMetadata(id); // GET /v1/files/{id}
const response = await client.beta.files.download(id);         // GET /v1/files/{id}/content
```